**Q: I started Claude Code in the wrong folder and I'm deep into a conversation. I figure switching directories mid-session will wreck the prompt cache, so I have to choose between the two. Correct?**

That trade-off isn't necessary from Claude Code 2.1.169 onward. The release added a slash command called `/cd`, which moves a session to a new working directory. It was designed to do this without breaking the prompt cache mid-session. You can keep the conversation you already have, use `/cd` to move the session to the directory you meant to work in, and carry on with the cache intact. If your version predates 2.1.169, update to get the command.